**Who has to act before your own KMS key can be attached**

Your Anthropic account representative is the first stop when you want Claude Models on Google Cloud (Anthropic managed) to use a Google Cloud KMS key of your own. The capability must be turned on for the Anthropic organization produced by account setup. After that, you open the Claude Console and follow the Google Cloud KMS setup procedure, in which the key is created, added, verified, and attached. The feature is called customer-managed encryption keys (CMEK).